A cycling magazine is building an assistant that answers reader questions such as "Which stages of this year's race cross the mountains?" Editors want current answers, and they want readers to see where each claim came from. Nobody knows ahead of time which websites hold the answer.

The web search tool on Claude Platform covers both needs, because it lets Claude search the web and cite the results. It is a server tool, meaning the Claude API executes the search itself and the application writes no search handler. In the Python SDK, add it to `tools`:

```python
client = anthropic.Anthropic()

response = client.messages.create(
    model="claude-opus-5-6",
    max_tokens=4096,
    messages=[{"role": "user", "content": "Which stages of this year's race cross the mountains?"}],
    tools=[{"type": "web_search_20250305", "name": "web_search", "max_uses": 10}],
)
```

A search shows up in the response as a `server_tool_use` block, and its `web_search_tool_result` block follows, paired by `tool_use_id`.